A graduate student is tinkering with his local copy of Anthropic's single agent loop kit, the starter kit for folding subagents into one agent loop. He asks Claude Code to fix a small bug in one of the scripts and wants to know what should happen before he trusts a report that the fix works.

The kit's CLAUDE.md, which sets the rules Claude follows when changing the kit, covers this. Before saying a change works, Claude is to run the test suite:

```
python3 -m unittest discover tests
```

The command uses Python's `unittest` discovery on the `tests` directory. Reading the edited code and judging it correct does not meet the rule; the claim that a change works comes after the tests have been run. The student can run the same command himself to check.